**A "mismatched tag" message that does not stop the run**

A log line like `ERROR:root:XML parsing error: mismatched tag: line 9, column 2` can appear in the middle of an evaluation without halting it. In one recorded 100-question run, messages of this kind turned up now and then, and processing simply moved on to the following question. That run is the end-to-end evaluation published on July 2, 2024 in the Claude Cookbook's "Retrieval augmented generation" guide, where a Claude 3.5 Sonnet judge returned XML verdicts on answers written by Claude 3 Haiku.